Repair-shop staff upload appliance manuals as PDFs and ask Claude to pull out the text. The developer behind the tool has pasted every PDF snippet the team owns into one instruction file and wonders how little could stay there.

That file is the `SKILL.md` of an Agent Skill, and once Claude loads it, each token competes with conversation history and other context. Anthropic's `pdf-processing` example Skill keeps only a brief quick start as inline code, extracting text in Python with the pdfplumber library:

```python
import pdfplumber
with pdfplumber.open("file.pdf") as pdf:
    text = pdf.pages[0].extract_text()
```

The rest is linked instead of included. Form filling lives in `FORMS.md`, the full method reference in `REFERENCE.md`, and common usage patterns in `EXAMPLES.md`. Claude opens those files only when needed, so the repair-shop developer can keep the extraction snippet inline and move the other material into linked files.